skill-creator is a plugin that offers the fastest way to create a Claude Code skill, according to Delba de Oliveira's July 22, 2026 article on verification loops. After installing it, you let Claude interview you. Skills matter here because writing one is the most common way to encode repetitive checking steps into a verification loop. The article's example prompt is:

```
/skill-creator Create a skill for verifying frontend changes end-to-end. Interview me about my workflow.
```